**I've sat through plenty of continuity reviews. My understanding is that What If the Steward Built This gives a clear verdict and expects the runbook to have been tried by someone else. Correct?**

Yes. According to its Claude marketplace listing, the What If the Steward Built This plugin by Lex from SigmaStudioz gives a plain-verdict review when you ask to have the Steward take a look. The listing names five things that the review covers:

1. The asset, with its numbers.
2. What stays protected and who may touch it.
3. The team's own past rule.
4. A runbook that a second person has performed.
5. A fallback for every single point of failure.

The fourth item is the one you had in mind: the listing's wording is "a runbook a second person has performed."